**A `session.start` hook that applies a message style**

The `session.start` hook runs when a Claude Code session starts, and a message-style mod uses it to call `$.theme.set`. This JavaScript mod sets a serif font and a blue bubble for your messages in the Desktop app's Code tab (Claude Code v2.1.329 or later):

```javascript
const style = {
  Text: { fontFamily: ['serif'], fontSize: 15, lineHeight: 22 },
  UserMessage: { backgroundColor: '#1d5fd1', color: '#ffffff', radius: [18, 18, 4, 18], padding: 12 },
}

export function register(on) {
  on('session.start', async ($, e, next) => {
    try {
      await $.theme.set({ style })
    } catch (error) {
      $.ui.log(error.message)
    }
    return next(e)
  })
}
```

If `$.theme.set` rejects the style, the `catch` block writes the error to the transcript.